`planning-goals` is a skill of the shopping agent in Anthropic's GitHub repository anthropics/commerce-agents, stored at `shopping-agent/skills/planning-goals/SKILL.md`. The shopping agent is the one a business embeds in its app for customers. The skill covers planning a set of items toward a goal, such as an event, a trip or a project, where the request comes together only as several purchases with a structure between them. It also covers later changes to a plan already presented. A single item, however carefully chosen, does not call for it.